At a trade fair, the admin of a garden-planning app needs the Claude Console for a demo, but the venue's Wi-Fi isn't a trusted network and the VPN is down. She selected **Allow admins to access this settings page from any IP address** when she set up IP allowlisting, a beta feature, so she can repair this herself.

She opens the Claude Console and clicks **Open IP allowlist**, or goes directly to platform.claude.com/settings/security. There she clicks **Add it** to add her current address, or turns the allowlist off, and then clicks **Save** and confirms. Access can take up to 15 minutes to return.

Claude Enterprise has the same route for an owner or primary owner, not an admin. It needs **Allow owners to access this settings page from any IP address** selected and starts from Claude in a browser or the **Organization and access** page in claude.ai.